**What is Epiq Access on the Claude marketplace? Is it a standalone app?**

It's a plugin. The Claude marketplace on claude.com lists Epiq Access with the description "Secure, identity-aware access to the Epiq Access platform," and its page carries an "Add to Claude" button. The plugin shares its name with the platform that it connects to. Once it is added, a user can ask Claude about things held in Epiq Access, such as projects, workspaces, applications, dashboards, work requests and support tickets. The listing also says that the same Epiq Access permissions and controls apply when the data is reached this way.